**What's the minimum we have to provision in AWS before turning on Enterprise Frontier Safeguards?** *Claude Platform on AWS, small team, trying to scope the work.*

One bucket. Enterprise Frontier Safeguards (EFS), which is in beta, requires storage that you own, so the bucket is mandatory. The encryption key is a separate, optional choice. If you attach no key, the workspace uses an Anthropic-managed key, and you have nothing to create in AWS KMS.

The alternative is a customer-managed key, meaning a key that you create in AWS KMS and register with Anthropic. Decide on that carefully: attaching your own key to a workspace is permanent, and it also turns off some features. Review the limitations of customer-managed keys before you save a workspace with one.